**Q: After Claude gives me top sites from Medidata, can it tell me where they are, or whether they have the equipment my neurology study needs?**

Yes, you can ask about both. With the Site Ranking service of the Medidata connector, location questions to Claude can cover the physical address of the top-performing sites in an indication, which sites are in your countries of interest, and the number of top sites by country or region.

For capabilities, you can ask Claude to do research, as in: "Can you research which sites have access to advanced neuroimaging equipment like tau PET and the capability to perform lumbar punctures?"

Site Ranking is available only to subscribed customers of Medidata's Intelligent Trials/Study Feasibility application, whose subscription access must match any queries.